A parking-finder app's developer dislikes that administrative changes come from a long-lived secret tied to nobody in particular. She wants a credential that expires soon and stands for a specific identity.

For a Claude Console organization, a token with the `org:admin` scope matches that wish. It is short-lived, it acts as either a person or a service account, and it manages the whole organization. A Console Admin API key, by contrast, is a stored secret that belongs to the organization and not to a person.

One limit affects her testing. When `org:admin` is the token's sole scope, the token can't call Claude, so trying it on a message request is no way to check that it works. Sending messages is the main job of a Developer API key, which works with APIs such as Messages.